**Q: First step of the Parameter Fixation Strategy in the Bio-Research plugin? And how long does it take?**

Phase 1 is the Parameter Inventory, allotted 10 minutes. In this step of the scientific-problem-selection skill in Anthropic's Bio-Research plugin, the scientist fills in a table for the current project idea covering six parameters, the choices that define the project: system, question, tool/method, application, timeline and resources. Each one is marked FIXED (must stay) or FLOATING (could change), and the table has a column for the reason it is fixed. The scientist then counts the FIXED entries. A count above two means, in the skill's words, "you may have over-constrained the problem."